OpusClip reported two time savings from Claude Code in Anthropic's case study. The company delivered a customer dashboard prototype with real data in one week, which bought its engineering team time to build the production version. It also reduced renewal brief preparation from hours to minutes per account, with the process now fully automated and visible in HubSpot.